**Finding out why the Python SDK couldn't reach Claude**

Aboard a touring band's bus, a setlist-and-notes tool sometimes fails with no reply from Claude at all. The log says only "call failed", so the developer can't tell whether the link was down or the request ran out of time.

The Anthropic Python SDK separates these cases. It raises `APIConnectionError` when it can't reach the API, and the subclass `APITimeoutError` when the request times out. The underlying exception is stored in `__cause__`:

```python
import anthropic

client = anthropic.Anthropic()

try:
    client.messages.create(
        max_tokens=1024,
        messages=[{"role": "user", "content": "Order tonight's twelve songs."}],
        model="claude-opus-5-6",
    )
except anthropic.APITimeoutError as e:
    print("Timed out:", e.__cause__)
except anthropic.APIConnectionError as e:
    print("Could not connect:", e.__cause__)
```

The timeout clause comes first because `APITimeoutError` is also an `APIConnectionError`, and the broader clause would otherwise catch it. By default, the SDK retries connection errors and timeouts up to two times.